**Worked example: a contact picker, from scaffold to directory submission**

Suppose a developer has an MCP server with a tool that acts on a contact, and the user must choose that contact from a list Claude can't rank. The `build-mcp-app` skill in the `mcp-server-dev` plugin (anthropics/claude-plugins-official) treats this as a signal for a picker widget, a piece of interactive UI rendered inline in the chat.

*Starting the widget.* The developer does not need to write the HTML from nothing. The skill's `references/widget-templates.md` supplies reusable HTML scaffolds, and picker is one of its four types, alongside confirm, progress and display. If a second tool later performed a destructive or billable action, the confirm scaffold would fit it, since the skill advises one focused widget per tool.

*Describing the tool.* Claude sees only the tool description when deciding what to call, so the description mentions the widget with wording such as "Opens an interactive picker".

*Looking things up along the way.* The templates file is one of six in the skill's `references/` folder. The other five are `iframe-sandbox.md`, `apps-sdk-messages.md`, `payload-budgeting.md`, `abuse-protection.md` and `directory-checklist.md`.

*Preparing to submit.* Before sending the app to the connector directory, the developer works through `references/directory-checklist.md`, which serves as the pre-flight check for submission. The skill's main instructions list what submission requires: OAuth or authless (`none`) access, tool `annotations`, and 3–5 PNG screenshots. Had the server used a static bearer token, it could be deployed privately but would be blocked from listing.